In one week, an in-house deal lawyer must review a folder of the target's documents, list the important contracts for the purchase agreement, and prepare a board approval without a meeting.

Three commands in the corporate-legal plugin of Anthropic's claude-for-legal repository match those jobs:

```
/corporate-legal:diligence-issue-extraction
/corporate-legal:material-contract-schedule
/corporate-legal:written-consent
```

The first is pointed at a folder in the VDR, the deal's data room, and returns findings categorized by the house materiality thresholds, which decide which contracts get full review. The second takes diligence findings and builds the disclosure schedule in the purchase agreement's format, so it follows from the first. The third searches the consents repository, where executed consents are stored, for precedent and then drafts a board or committee written consent in house format.

The thresholds and formats come from the plugin's cold-start interview. Each output is a draft that an attorney reviews.